The team behind a long-running coding agent moves its prompt caching markers forward through the conversation as the history grows. After reading that earlier content must stay the same for thinking blocks to remain valid on Claude Fable 5.2, they wonder whether they have to choose between caching and keeping Claude's reasoning.

No such choice is needed. The Claude API's prefix check, which runs on models with preserved thinking such as Claude Fable 5.2, tests whether `system`, `tools`, or an earlier message changed after a thinking block was produced. `cache_control` markers are not counted in that test. A marker says where to cache, and it isn't content that Claude reads. The agent can add, move, or remove its `cache_control` markers between requests without failing the prefix check, provided the content that the markers sit on is sent back unchanged.